**Q: Claude Managed Agents environment, `limited` networking, added pip packages, got a 400. Why?**

With `limited` networking, `config.packages` requires `allow_package_managers: true` in the networking config. That flag defaults to false, so a request that lists packages without setting it returns a 400.

`config.packages` is the environment setting that pre-installs packages and caches them across the sessions that use the environment. Claude Managed Agents supports six managers, `apt`, `cargo`, `gem`, `go`, `npm` and `pip`, and runs them in alphabetical order. Versions can be pinned, for example `pandas==2.2.0` or `express@4.18.0`.